Strict tool use, enabled per tool with `strict: true`, has an eligibility condition on Claude Opus 5.6: the tool must be a custom tool, and its `input_schema` must fit the JSON Schema limitations. One of those limitations is that every object sets `additionalProperties: false`. The field is `inputSchema` in Java and PHP and `InputSchema` in C# and Go. Code that adopts strict tools has two further jobs, removing nonstandard schema keywords and handling output that fails the schema.